**Questions and answers: what Claude Code users did with permission prompts**

The figures below are Anthropic's, published on August 7, 2026 as part of its case for making auto mode the default in Claude Code.

*How often did users say no to a permission prompt?*
Rarely. The rejection rate for individual permission requests was 3%, meaning 97% were approved.

*Were users equally permissive with everything Claude showed them?*
No. When Claude presented a plan for approval, users turned it down 39% of the time.

*Does a 97% approval rate prove carelessness?*
Anthropic's claim was more measured. It noted that most prompts are likely for safe, routine commands, and argued that so high a rate nonetheless suggests many people were clicking reflexively.

*Did settings files show the same habit?*
They did, according to Anthropic. As of June 2026, 49.5% of active CLI users had hand-written a Bash allow-rule, which lets matching shell commands through, and the share was rising roughly 5 percentage points every 5 weeks. Rules allowing any shell command accounted for 5% of users, and interpreter rules such as `Bash(python:*)` or `Bash(node:*)`, essentially equivalent in practice, for another 43%.

*How many went beyond allow-rules?*
Anthropic counted 62% of users as having used `bypassPermissions` or clicked "don't ask again" on Bash. A quarter of interactive sessions, 25%, started in bypass permissions mode.

*What does auto mode do in place of prompting?*
It sends every tool call through a classifier aimed at blocking actions that are irreversible, destructive, or directed outside the user's environment. Anthropic's stated design goal was to balance the desire not to be interrupted against a system that helps avoid harmful actions.